Two sisters each run a business. One has an online candle store built on Shopify, Stripe and Xero. The other runs a tutoring service from a spreadsheet. Both want to know whether Claude can work with what they have.

The Claude for Small Business plugin works with 37 partner connectors, the links between Claude and outside tools. Among them are Intuit QuickBooks, PayPal, HubSpot, Shopify, Salesforce, Gusto, Square, Stripe, Xero, Canva, Docusign, Google Workspace, Microsoft 365, Slack, and Zapier. All three of the candle seller's tools are on that list.

The tutor has an option too. An owner with no connectors can upload a spreadsheet or statement, and most of the plugin's workflows still run. That means most, so some may not.